An orchard manager has thousands of drone photos of fruit trees and needs each apple marked before any model can learn from them. Half the images sit on her laptop, and a contractor handed over labels that seem to be broken.

This is the job of the `yolo-datasets` skill in the Ultralytics YOLO plugin for Claude. The skill is for uploading, annotating, building, converting, analyzing or debugging datasets, either in Ultralytics Platform or in local YOLO. Annotating here means marking the objects in each image. For the large unlabelled batch, the skill covers Platform dataset management along with Smart and Batch Annotation. For the contractor's files, converting and debugging are among its listed uses, and because it includes local YOLO, the photos on her laptop are in scope too.